A developer at a podcast-transcription startup wants a nightly job that copies organization events into the team's monitoring system. An admin handed over a key made months ago, before the Compliance API was switched on, and the job can't read the events.

Those events live in the Compliance API's Activity Feed. For Activity Feed access, an organization admin creates a Console Admin API key in Claude Console, and the order of steps matters. The key carries the `read:compliance_activities` scope only if the admin creates it while the Compliance API is enabled for the organization. The old key predates enablement, so it lacks that scope.

The fix has two steps. First confirm that the Compliance API is enabled for the organization. Then have an organization admin create a new Admin API key (`sk-ant-admin01-...`) in Claude Console and give that one to the nightly job.